Which result event a tool call receives in an Amazon Bedrock session of Claude Managed Agents (beta) depends on where the call was handled. When it goes to the sandbox, the result normally appears as `user.tool_result`, even if the sandbox never starts or becomes unresponsive. Neither result event can be submitted by a client. When the service itself executes or ends the call, as with memory tool calls or interrupted and denied built-in calls, the event is `agent.tool_result`.